Signing off on an employee handbook change is the job of HR or legal leadership. Telling employees about the change and keeping track of their acknowledgments also fall outside what Claude is asked to do when it reviews the edit. Anthropic lists all three tasks as out of scope for `handbook-updates`, the skill in its employment-legal plugin that diffs proposed handbook changes and flags their ripple effects.